A developer who wants to check a Claude Code slash command before deployment and distribution can follow a systematic testing approach published by Anthropic. The stated aims are commands that work correctly, cope with edge cases and give users a good experience. Working systematically, the guidance says, finds problems early and builds confidence that a command is reliable. These strategies are written up in testing-strategies.md, one of the reference files of the command-development skill in the plugin-dev plugin, found in the anthropics/claude-plugins-official repository on GitHub.